**Choosing the container field name by union and SDK version in Go**

Setting a container on a union in Claude Go SDK v2 means checking both the union and the installed version. On a beta union with an older v2 release, the field ends in `s`. On a beta union with the latest release, the `s` has been dropped. On `MessageCreateParamsContainerUnion`, the `s` stays regardless. The two spellings are `OfContainers` and `OfContainer`, and v2 has no constructor named after the renamed beta field.